**Writing script paths inside a skill's support files**

Suppose a code block in a support file matching `references/*.md` tells the agent to run a script bundled with an Agent Skill. The path is written as shown below, even though the file containing it sits in `references/`. Agents execute commands from the top of the skill's folder, so execution paths start there. That location is the skill directory root, and relative paths from it are resolved by the agent automatically, with no absolute path required.

```bash
bash scripts/validate.sh "$INPUT_FILE"
```